**Q: Any example of a company rolling out Claude Code auto mode to everyone at once?**

Garner Health did, according to Anthropic's August 7, 2026 article. It pushed auto mode as the default to all 550 employees via managed settings, the admin-controlled configuration where an organization-wide default for Claude Code can be set. Anthropic reported that the move standardized a company-wide software development lifecycle (SDLC) that no longer depends on hand-curated command allowlists, which are manually maintained lists of permitted commands. In auto mode, a classifier evaluates each tool call instead of Claude Code prompting the user to approve it.